# When Terraform state and Claude Platform disagree

The Anthropic Terraform provider relies on state, Terraform's record of the objects under management. State and the live platform can diverge in two ways, and each has its own remedy.

## Changes made outside Terraform

Drift is the name for a change that someone makes to a managed resource without going through Terraform. To catch it, schedule regular runs of both of these commands:

```bash
terraform plan
terraform plan -refresh-only
```

The second command has a specific use with federation rules. If someone has enabled a federation rule in another workspace, `terraform plan -refresh-only` displays that change. The display is conditional: it appears only when no `terraform apply` has run since the rule was changed. Once an apply has happened, you can't rely on the command to reveal it.

## Objects that state never recorded

The other gap opens during creation. Following a server error, a dropped connection or an interrupted apply, an object may have been created without being written to state. The provider is deliberately cautious here. For most creates it sends no retry after a server error or dropped connection, because a repeat could duplicate the object.

Closing this gap is a manual task. Check whether the object exists, and import it if so, using an `import` block with the import ID format shown on the resource's Terraform Registry reference page. An object left unimported can make the following apply fail or create a duplicate.